**Where do the encryption keys go on Kubernetes versus Compose?**

*Two installs of self-hosted Claude Managed Agents, one on each. I'm writing our rollback runbook and need the step for the log line `sealed under a different encryption key`.*

The step is the same for both: hand the old server the keys from your encryption key rotation, then start it again. Only the location changes:

- **Kubernetes:** set the variables in the `cma-server-keys` Secret.
- **Docker Compose:** set them in the old `.env`, the one that belongs to the release you're returning to.

Two variables are involved, `CMA_STORE__CREDENTIALS_ENCRYPTION_KEY` and `CMA_STORE__CREDENTIALS_ENCRYPTION_KEYS_RETIRING`. The first takes your newest encryption key. The second depends on whether you're redeploying or restoring a backup, so give each case its own line in the runbook.